**Q: If my Zoom app asks for `chat_contact:write`, I figure listing the user's contacts comes along with it. True?**

The API lists don't show that. In the classic OAuth scopes reference of the Zoom plugin in Anthropic's knowledge-work-plugins repository, `chat_contact:write` covers one API, Send new contact invitation. Its admin counterpart, `chat_contact:write:admin`, covers that same single API.

Contact lookups sit under `chat_contact:read`, described as "View current user's team chat contact information". It has two associated APIs: Get user's contact details and List user's contacts. For an app that both lists contacts and sends invitations, the two functions fall under different scopes.